A paralegal at a small software company has just installed Anthropic's Product Counsel plugin (`product-legal`, in the GitHub repository anthropics/claude-for-legal). She wants it to know that she works inside a company rather than at a law firm. The setup interview asks about exactly this:

```
/product-legal:cold-start-interview
```

Part 0 of the `cold-start-interview` skill closes by asking for the practice setting. The options are solo / small firm (no hierarchy), midsize / large firm, in-house, government / legal aid / clinic, or "My practice doesn't fit any of these." She picks in-house. The skill tells Claude to record her answer under `## Who's using this` in the practice profile, the plugin's configuration file at `~/.claude/plugins/config/claude-for-legal/product-legal/CLAUDE.md`. The answer also determines which questions come later in the interview.